Getting Claude-powered solutions into production for financial institutions and e-commerce organizations is the stated focus of one Select-tier service partner on the Claude Marketplace. By its own account, a proprietary platform named AIConsole and 100+ experts in AI, banking and technology let its enterprise clients launch agentic commerce solutions, AI workflows and AI agents at scale. That partner is 10Clouds Financial Institutions.